**Briefing: where lead-triage waits for the owner**

Lead-triage (version 0.1.1) is a skill in Anthropic's small-business plugin, found in the anthropics/knowledge-work-plugins repository on GitHub. It scores inbound HubSpot leads, ranks those worth calling today with talking points, drafts follow-ups and proposes meeting times. Its standing instruction to Claude is that nothing gets sent or booked without owner approval. Three steps show how consent works in practice.

**Spending credits.** Some leads have no associated company in HubSpot. If Apollo or Clay is connected as a lead-data connector, the skill can derive industry and company size from the email domain. The lookup is metered, so Claude first reports how many rows it would enrich and what that costs in credits. A yes covers that run only, and enriched values are not written back to the CRM.

**Writing emails.** Claude offers follow-up drafts and writes one per selected lead, using the plugin's shared voice profile to match the owner's voice. Drafts are shown and not sent. Where no profile exists yet, Claude requests three emails the owner was happy with. An owner who declines receives plain, neutral drafts labeled as un-voiced, since inventing a personality is forbidden. Without Mail, the subject and body are handed over in chat for pasting, which the skill counts as a complete outcome.

**Proposing calls.** Slots are also offered first. On a yes, Claude proposes two options per lead from open 30-minute Calendar windows in the next two business days, keeping 15 minutes clear on either side of existing events. Creating an event needs explicit approval. Without Calendar, Claude asks the owner for two or three windows and does not invent times.